`instructions=""` in a Bundle update request clears the instructions of a Claude Tag Bundle, which is a named set of access (such as connectors, plugins, and domains) attached to Slack channels or workspaces. The empty string goes to the same update method that replaces the text. In the Python SDK:

```python
client = anthropic.Anthropic()

bundle = client.beta.organization.claude_tag.bundles.update(
    "capp_011CZkZjLP1cWxj5EtMmdgbq",
    instructions="",
)
```

The Claude Tag API is a beta offered only to Claude Enterprise organizations, and changes need the `write:claude_tag` scope.